In the first 30 days after a March 2026 launch, 1,400+ organizations made use of a new integration between Claude and a work management platform, and it logged 1.76 million tool calls, according to the Smartsheet case study. With 36+ supported operations, it allows people to view their work, create it and manage it without leaving a conversation with Claude. Its name is the Smartsheet MCP Connector for Claude.